**`aws-external-anthropic:*` and Claude Console role selection**

An IAM statement allowing `aws-external-anthropic:*` also allows `AssumeConsole`, the permission for signing in to the Claude Console on Claude Platform on AWS. With no condition on `aws-external-anthropic:Capability`, it lets the principal pick either Console role, Admin or Developer. The same holds for any other statement that allows `AssumeConsole` without that condition. Narrowing the choice requires that `AssumeConsole` be allowed only in a statement whose `aws-external-anthropic:Capability` condition is `admin` or `developer`.